**Keeping a Claude Code subagent's database access read-only**

Restricting a Claude Code subagent to read-only queries takes two layers. The first is a read-only database user, needed because a keyword check catches only the common SQL write keywords and lets other writes through. The second is that keyword check itself: a script run ahead of each Bash call by a `PreToolUse` hook whose matcher is `"Bash"`. The `db-reader` subagent sets it up with this frontmatter:

```yaml
---
name: db-reader
description: Execute read-only database queries
tools: Bash
hooks:
  PreToolUse:
    - matcher: "Bash"
      hooks:
        - type: command
          command: "./scripts/validate-readonly-query.sh"
---
```